**Why a skill added on desktop shows up on mobile**

Add a skill, an MCP connector, or a plugin in the Claude desktop app or in claude.ai, then sign in on your phone, and it's available in chat there. The same goes for chat on the web and on desktop. Signing in to Claude Code with that same account brings it into Claude Code too. The reason is that these additions are saved to your Claude account.